**Zero data retention: one exception for workload authorization grants**

Zero data retention (ZDR) eligibility does not extend to workload authorization grants, the beta feature through which a Claude Managed Agents agent calls an MCP server as itself. A single exception exists: self-hosted Managed Agents under Legacy ZDR. Sessions in Managed Agents are stateful resources, so a session's transcript stays stored until you delete it.